Brightdeck, a presentation plugin in the Claude marketplace, works from a description. By its listing's account, the user describes the deck they need, and Brightdeck generates a designed presentation containing tables, charts and illustrations. The result exports to native PowerPoint format (.pptx), and the listing states that it is fully compatible with three presentation programs: PowerPoint, Google Slides and Keynote.